# Worked example: three laptops and the configuration copy in Claude Desktop

An organization manages Claude Desktop through the Enterprise Admin Console. Laptop A runs 7.37095.0 and is open. Laptop B runs 2.7032.0 with the app closed. Laptop C runs a release older than 2.7032.0.

**Starting state.** A and B each hold a partial copy of the last configuration they downloaded. It contains the organization's ID and name, the **Block essential telemetry** and **Block nonessential telemetry** switches, the **Microsoft 365 native sign-in broker** and **Default Quick Entry shortcut** settings, and some restrictions, such as **Allow local MCP servers** turned off or **Block nonessential services** turned on. If **Block auto-updates** is on, A's copy includes that restriction and B's doesn't, because it joined the copy in 7.37095.0.

Either copy can also carry the **Disabled built-in tools** list and **Skip WebFetch domain check** turned on. Neither records whether the Claude and Code tabs are available, or other lists such as the permitted folders and network hosts. C keeps the whole configuration except secrets.

**The change.** An administrator opens **Organization settings**, finds **Telemetry & updates** under **Desktop 3P**, and turns on **Keep only your organization ID and restrictions on disk**.

| Laptop | Result |
| - | - |
| A | Trims its copy at the next configuration check (every 10 minutes by default), with no relaunch |
| B | Trims its copy at the next launch that downloads the configuration |
| C | Ignores the switch and still keeps everything except secrets |

After trimming, A and B hold only the organization ID and restrictions.